**Reading a Zoom RTMS failure code**

A duplicate connection in Zoom RTMS yields code 8 for signaling and 16 for media, named `STATUS_DUPLICATE_SIGNAL_REQUEST` and `STATUS_DUPLICATE_MEDIA_DATA_CONNECTION`. An invalid signature is 3, `STATUS_INVALID_SIGNATURE`, and an invalid RTMS session ID is 40, `STATUS_INVALID_RTMS_SESSION_ID`. Code 43 reports an invalid transcript source language under the identifier `STATUS_INVALID_MEDIA_TRANSCRIPT_SROUCE_LANGUAGE`. Success is 0, `STATUS_OK`. These six appear in the partner-built Zoom plugin's manual WebSocket example (anthropics/knowledge-work-plugins), and they are not the complete set of RTMS codes. The example logs a failed media handshake with its code:

```javascript
console.error('Media handshake failed:', msg.status_code);
```